**`toScreenshot()`: the reverse conversion for `cursor_position`**

`toScreenshot()` (`to_screenshot()` in Python) is a helper you write for a beta computer toolset driver in Anthropic's SDKs when screenshots and display differ in size. Apply it to the position that `cursor_position` reports.

```typescript
const SCREENSHOT_SIZE = { width: 1280, height: 720 };
const DISPLAY_SIZE = { width: 2560, height: 1440 };

function toScreenshot(x: number, y: number): [number, number] {
  return [
    Math.floor((x * SCREENSHOT_SIZE.width) / DISPLAY_SIZE.width),
    Math.floor((y * SCREENSHOT_SIZE.height) / DISPLAY_SIZE.height)
  ];
}
```

The forward conversion, `x * display_width // screenshot_width` and likewise for y, runs on every `coordinate` and `start_coordinate` before you act. A `zoom` `region` takes the same factor. Clicks and scrolls without a `coordinate` happen at the cursor and need no conversion.